A podcast producer who also codes keeps a small program on his laptop that sends episode transcripts to the Claude API for show notes. He runs it by hand, and it uses a key that the team made long ago and never linked to anyone's account. He wants to get off that key and wonders what to use instead.

A key with no linked account is a legacy workspace key. It acts as no one and keeps working after the people who set it up have left. Claude Platform's recommended replacement depends on where the code runs, and for code that you run on your own computer it is CLI sign-in.

His laptop program falls in that category. The setup is described under "Sign in with the CLI" on Claude Platform's Authentication page.